**`sonnet` and `opusplan` on AWS in Claude Code 2.1.354**

The model names `sonnet` and `opusplan` were changed to Sonnet 5.6 in Claude Code 2.1.354 for most Amazon Bedrock regions, where they had used 4.5, and for Claude Platform on AWS, where they had used 4.6. The change turns the to-do list off. This variable keeps it:

```
CLAUDE_CODE_ENABLE_TODO_TOOLS=1
```

Terminal and VS Code sessions moved to Sonnet 5.6 on Amazon Bedrock also start in auto mode if no mode is set. Setting `disableAutoMode` to `"disable"` stops that.